Step 4 of Anthropic's single-agent-loop-kit skill, which wraps a subagent as a tool that the main agent calls, carries a warning about example ids. A real id should not appear as an example in the tool's description or in its schema. The reason given is that the main agent can quote that id to a user. Two alternatives are allowed: describe the format of the id, or use an id that cannot exist.